Joins and data cleaning in a Google spreadsheet can be handled by having Claude move a range of cells into Python and then return the results to the sheet. Formulas, pivot tables, native Sheets charts, and new tabs are also within Claude's reach. These Google Sheets capabilities come from Anthropic's Claude for Google Workspace add-on, which was in public beta as of October 6, 2026.